**Connected** and **Connection failed** are the two results a Claude Platform admin can see when testing a customer-managed encryption key (CMEK) in the Claude Console. The first means the check passed, and the second means it did not and troubleshooting is needed. To run the test on a Google Cloud KMS key, find it in the **Encryption keys** list and click **Verify** next to it.